An e-commerce platform team pushed its Claude Code rules to every workstation through its device management tool. The rules hold on laptops, yet a developer notices they are absent when she runs a cloud session in an Anthropic-hosted environment.

That gap is expected. Endpoint-managed settings, the ones deployed to devices through OS policies or managed settings files, don't reach Claude Code cloud sessions in Anthropic-hosted environments. Organizations whose developers run cloud sessions should configure server-managed settings as well. These are delivered from Anthropic's servers, and an Owner or Primary Owner on a Claude for Teams or Claude for Enterprise plan sets them at **Organization settings > Claude Code > Managed settings** in the claude.ai console.

Self-hosted environments differ. Sessions there also read the managed settings file in the runner image, and Claude Code's settings precedence determines when that file applies.